**Flashcards: exceptions and conditions around Claude's effort parameter**

Effort controls how many tokens Claude spends on a response. Each card pairs a prompt with the condition that is easy to forget.

**Card 1.** *Which extended-thinking-only model accepts effort?*
Claude Opus 4.5, and no other. Effort is chosen for the task first, and `budget_tokens`, the thinking token budget, is then set for the depth of reasoning required.

**Card 2.** *What is the status of Claude Opus 4.5?*
It is deprecated on Anthropic-operated platforms. Retirement schedules on partner-operated platforms are set by those partners.

**Card 3.** *Which Claude Platform feature gives Claude a token allowance for a long agentic task?*
Task budgets. The budget covers the full agentic loop and helps the model self-regulate.

**Card 4.** *Which adjective describes a task budget?*
Advisory.

**Card 5.** *Is effort eligible for zero data retention?*
Yes, with restrictions that apply to Covered Models. Effort is also eligible for HIPAA readiness, and it is available on select models rather than all of them.

**Card 6.** *What carries a per-message effort change in the Claude Messages API?*
A `system` message inside `messages`, which sets a new level for later turns and keeps the prompt cache. The model must support per-message effort.

**Card 7.** *An agent is set up in Claude Managed Agents with no effort value. What happens?*
A default level applies, and for some models it is not the Messages API default. A value can go in `effort` on the agent's model object or in a session's model override.